`claude mcp add`, the Claude Code command for adding an MCP server, reports two different policy errors depending on which list stopped it. A server that appears on a denylist (`deniedMcpServers`) yields `Cannot add MCP server "<name>": server is explicitly blocked by enterprise policy`. A server missing from the allowlist (`allowedMcpServers`) yields `Cannot add MCP server "<name>": not allowed by enterprise policy`. In both messages, `<name>` stands for the server's name.